**Questions and Answers: What the Spotify Plugin for Claude Offers**

*Does the Spotify plugin in the Claude marketplace handle anything besides music?*

Yes. Its listing on claude.com says that people can use Spotify in Claude to find podcasts and audiobooks suited to their interests.

*Can it build a playlist from a description of a mood?*

The listing describes this for one group of users. Those who subscribe to Spotify Premium can describe a vibe, meaning the feel they want from the music, and a personalized playlist is made to fit that description. The statement is worded for "Spotify Premium listeners", whereas the line about podcasts and audiobooks mentions no subscription level.

*What if Spotify is playing on one device and the listener wants it on another?*

Device switching is among the listed features. From Claude, a user can see where Spotify is playing at the moment and change to a different device in order to continue listening.

*Which tools come with the plugin?*

Six appear under the Tools heading of the marketplace entry. In the order shown, they are `create_playlist`, `get_currently_playing`, `search`, `add_to_library`, `fetch_tracks` and `Remove_from_library`.

*Is the capital letter in the last tool name intended here?*

It reproduces the marketplace entry exactly. The name `Remove_from_library` starts with an uppercase R there, unlike its counterpart `add_to_library` and the four other tools, which are all lowercase.